**`Input`, `Select`, and `Svg` props ignored in VS Code**

`Input`, `Select`, and `Svg` are elements that a Claude Code mod (a plugin with a hooks module) can return from a `ui.render` hook. The VS Code extension ignores some props on each and draws the element as if they had been left out:

- `Input`: `autoFocus` and `rows`
- `Select`: `autoFocus`
- `Svg`: `isInteractive`

The same extension ignores `autoFocus` on a `Button` as well.